**`relay_stream` in the Slack data analyst bot**

`relay_stream` is the Python function in the Claude Cookbook's Slack data analyst bot that bridges a Claude Managed Agents session's event stream and a Slack thread. It stores the latest non-empty text block from `agent.message` events as the summary. The first `agent.tool_use` event triggers a single "Running analysis..." post. At `session.status_idle` the loop breaks, and the function goes on to post the summary and upload the files the agent wrote. The excerpt below shows those three branches of the loop.

```python
summary = ""
posted_progress = False
for ev in client.beta.sessions.events.stream(session_id):
    t = ev.type
    if t == "agent.message":
        for b in ev.content:
            if b.type == "text" and b.text.strip():
                summary = b.text
    elif t == "agent.tool_use" and not posted_progress:
        app.client.chat_postMessage(
            channel=channel, thread_ts=thread_ts, text="Running analysis..."
        )
        posted_progress = True
    elif t == "session.status_idle":
        break
```